**Designing one MCP server for several Claude surfaces**

The same tool may be called from claude.ai, from Claude Desktop, or from Claude Code, and these don't all accept the same amount of output or wait the same length of time. A developer writing an MCP (Model Context Protocol) server for Claude therefore checks each tool's result size and call duration against two sets of values: one for the hosted surfaces, claude.ai and Desktop, and another for Claude Code. Those values are Claude's size and timeout limits, which the server is meant to be designed within.